A healthcare organization that wants Claude to search, validate and explore the medical coding hierarchies behind HIPAA-compliant billing and clinical documentation needs to give Claude access to the code sets themselves. That access comes from the ICD-10 connector, which appears under the name "ICD-10 Codes". It covers the 2026 edition of ICD-10-CM for diagnoses and ICD-10-PCS for procedures, and it works through Claude's support for remote connectors.